# Questions about what carries over in a self-hosted Claude Managed Agents upgrade

**Who grants access to self-hosted Claude Managed Agents?**
Contact your Anthropic account team to request it.

**What has to move to the new directory if I use agent identity on Docker Compose?**
The `agent-identity` directory, because it contains the key that signs agent tokens. Copy it into the new Compose directory with `cp -a` each time that you upgrade, and prefix the command with `sudo` when root is the owner. Your `volumes:` edit has to be repeated in the new `docker-compose.yml` as well.

**Can an upgrade remove session files?**
On Kubernetes, an upgrade from 0.16.0 or earlier can. The `/workspace` volumes at risk belong to sessions that were deleted or lost in a restore, and the deletion is permanent. Copy what you need using your own Kubernetes tools before you leave the old release.

**How do I learn which sessions are affected?**
Search the log of the dispatcher, which manages the sandboxes of an environment:

```bash
kubectl -n cma logs deployment/cma-dispatcher --since=6m \
  | grep "could not check the claim's session" | grep "403 Forbidden"
```

Run it once per environment, replacing `cma` with that environment's namespace. The session's identifier follows `session_id` on each line.

**A session that I expected isn't listed. What should I do?**
These log lines are written at 5-minute intervals. Wait, then run the same command again.

**When does this preparation happen?**
Extra upgrade work is done while the old release still runs, with settings changed only in the new release's files, unless a specific case gives other instructions.